Code that sends `budget_tokens` to the Claude Messages API gets a 400 error on Claude 4.7 and later models, so it must be updated before moving to them. Take the budget out, and select an effort level as the new control over depth and cost. Then set the type inside `thinking` as shown below, which moves the request from deprecated extended thinking to adaptive thinking.

```json
{"type": "adaptive"}
```